**Request diffs and code reading come before replays**

The diff of consecutive request bodies and the read-through of harness code do two jobs in a hunt for prefix breaks, the edits to earlier conversation content that invalidate `thinking` blocks on models with preserved thinking, such as Claude Mythos 5.2. Done first, they indicate where to look before any money goes to replays against the Claude API. They are needed again afterward: once the API has named the shape of an edit, the diff and the code localize it to one line.